**Stdio and streamable HTTP compared**

The example server in the mcp-builder skill's Node/TypeScript guide (Anthropic's anthropics/skills repository) can run over either of two transports, the mechanisms that carry Model Context Protocol (MCP) traffic. The guide covers v1 of `@modelcontextprotocol/sdk` and should be used only for projects that already depend on v1.

| | stdio | Streamable HTTP |
|---|---|---|
| Use | local | remote |
| Startup function | `runStdio` | `runHTTP` |
| Class | `StdioServerTransport` | `StreamableHTTPServerTransport` |
| Transport created | once at startup | anew for each request |
| Selected when | `TRANSPORT` is anything other than `http`; default is `stdio` | `TRANSPORT` equals `http` |
| Port | none | `PORT`, default 3000 |

The local version needs little code, and it reports its status with `console.error`:

```typescript
const transport = new StdioServerTransport();
await server.connect(transport);
console.error("MCP server running via stdio");
```

The remote version builds an Express app with `express.json()` and serves a POST `/mcp` route. The handler arranges for the transport to close when the response closes, connects the server, and then passes the request on:

```typescript
const app = express();
app.use(express.json());

app.post('/mcp', async (req, res) => {
  const transport = new StreamableHTTPServerTransport({
    sessionIdGenerator: undefined,
    enableJsonResponse: true
  });
  res.on('close', () => transport.close());
  await server.connect(transport);
  await transport.handleRequest(req, res, req.body);
});
```

Both startup functions begin the same way. Each checks for the required `EXAMPLE_API_KEY` environment variable and, if it is missing, prints an error and calls `process.exit(1)` before any transport is created.